**Q: I'm new to the Model Context Protocol community and trying to work out who looks after what. Does every maintainer cover the whole project, or do they have their own patches?**

It depends on the role. Core Maintainers and Lead Maintainers of the Model Context Protocol (MCP) are responsible for all aspects of the project. That covers documentation, issues, suggestions for content, and all other parts under https://github.com/modelcontextprotocol.

Maintainers have a narrower remit. They drive specific components, such as SDKs, documentation or Working Groups, and they are responsible for the documentation, issues and content suggestions in their own area of the project. That boundary defines their responsibility without confining them: Maintainers are encouraged to take part in general maintenance of the MCP projects too.